An online-store theme editor includes a coding assistant that stops to ask the merchant's permission before nearly every file change. Its builder wants strong results from Claude Opus 4.8 without token usage climbing through each session.

Three changes serve both goals in a coding product on Claude Opus 4.8. First, set the effort parameter, which trades capability against speed and token spend, to `xhigh` or `high`. Second, add autonomous features, for instance an auto mode in which the assistant keeps working without pausing for the merchant. Third, cut the number of human interactions that the product requires.

Fewer interruptions matter because Claude Opus 4.8 reasons more after user turns, so interactive sessions tend to use more tokens. With fewer check-ins, the merchant's opening message needs to state the task, the intent and the relevant constraints.